**Q: My MCP server has one tool that starts an order and others that modify it. How much do I have to rewrite so the later tools can find the right order?**

You change your code in two places, using what the MCP (Model Context Protocol) specification calls a handle, an ID that identifies one record across tool calls.

1. In each tool that creates a new record, generate a unique ID, save the record under that ID, and return the ID to Claude.
2. In each tool that reads or changes the record, add the ID as an input and use it to find the record.

For a print shop's server, `start_order` would return the handle and `add_photo` would accept it. A room booking server does the same thing: `create_event` returns an `event_id`, and `add_room` takes `event_id` as an input.